An aquarium's visitor-guide app has a settings screen that colors each model group as "customized" or "default." One group refuses to fit: some of its caps were set by the team and one was not.

The label belongs on each limit. With `include_inherited=true`, a single entry from the Rate Limits API's workspace list endpoint (Admin API credentials required) can mix overridden and inherited values, and `source.type` separates them. Two limits from an example Claude Opus 5.5 group entry:

```json
[
  { "type": "requests_per_minute", "value": 1000, "org_limit": 4000, "source": { "type": "workspace" } },
  { "type": "output_tokens_per_minute", "value": 800000, "org_limit": 800000, "source": { "type": "organization" } }
]
```

A `workspace` source marks an override stored on the workspace, here 1000 requests per minute against the organization's 4000. An `organization` source marks an inherited value, for which `value` equals `org_limit`, as with the 800000 output tokens. The screen should read `source.type` on every row.